`notify` is the notification method of `ListenerContext`, the context object handed to TypeScript listeners in the email-agent demo of the anthropics/claude-agent-sdk-demos repository. It takes a required `message` string and an optional second argument of type `NotifyOptions`. The method returns `Promise<void>`, the same return type as the interface's email operations.

```typescript
notify(message: string, options?: NotifyOptions): Promise<void>
```